**Laravel Boost: What It Is and How It Connects to a Project**

Laravel Boost is a development toolkit for Laravel applications, listed as a plugin in the Claude marketplace. It takes the form of an MCP server, which in this case is the running component through which Claude reaches a Laravel application. Its stated purpose is to provide intelligent assistance for Laravel applications.

The link to a project goes through Artisan commands, which are commands of the form `php artisan ...`. Laravel Boost integrates directly with a Laravel project through such commands, and the plugin's MCP server runs by way of one of them:

```
php artisan boost:mcp
```

Running as an MCP server via this command, the plugin gives Claude direct access to two things: the application's structure and its capabilities. According to the marketplace listing, this arrangement enables real-time assistance with Laravel's conventions and best practices while the developer codes.

The listing describes the help as context-aware and aimed at common development workflows. It names four of them as examples:

1. Eloquent database queries
2. Route management
3. Schema migrations
4. Framework-specific code generation

The four are introduced with the word "including", so they illustrate the common workflows that Laravel Boost supports without being presented as a complete list.